`relay authenticated` lines in a Claude Enterprise MCP tunnel client's log are limited evidence. They show that Anthropic accepted the connect token, but they don't prove that the tunnel is connected right now, or that the domain and certificate are correct. For that reason, when an MCP server has a connector, the next step is to test the tunnel with a tool call.